**Q: Our platform team hosts plugins for several business units. Some units are on Claude Enterprise, one has HIPAA readiness switched on, and one only has a Claude Console organization. Can a single automation manage plugins for all of them?**

No. Only the Claude Enterprise organizations without HIPAA readiness can be covered. The Plugins API is restricted to Claude Enterprise, so the Claude Platform (Claude Console) organization is out, and so is any organization with HIPAA readiness enabled.

For the eligible organizations, your automation can inventory plugins, publish plugins and new versions from your own pipelines, decide which version members are served, control who can use each plugin, download plugin files so they can be reviewed, and check a Git marketplace before anyone connects it.